**Q: I'm getting a new laptop and want to take my Claude Desktop data along. We use Claude for Government, and I don't see an export button anywhere. Where is it?**

The **Export…** button belongs on the **Import & export** page in Claude Desktop's **Settings**, and the export produces a zip file that you import on the new computer. If the page or the button is missing, there are two likely causes: your app is out of date, or your organization hasn't turned on export and import.

Start by updating Claude Desktop to the latest version. If the page or button is still missing afterward, ask your administrator to turn on the setting named **Export and import between computers**.